**Do I have to write my own summarization step for long Claude API conversations?**

*My chat app's history keeps growing. I assume I need a second call that summarizes old messages, plus code to prompt it. Is there anything built in?*

There is: compaction, a beta feature of the Claude API. Compaction takes the older turns of a conversation and replaces them with a summary. Claude writes that summary on the server, so you don't need summarization code of your own.

It comes in two kinds. With compaction on demand, you request the summary yourself and swap it into the history. With compaction at a token threshold, the API compacts once input tokens reach a trigger you set. In both cases the summarizing itself happens on the server.